The MCP Agents Interest Group lists Prototypes and Proposals as part of its scope. It develops narrowly scoped proofs of concept where they help settle a choice for the Model Context Protocol (MCP): introduce an Agents Extension, evolve Tasks, or rely on existing MCP primitives. Any proposed agent protocol surface is evaluated through prototypes and implementation feedback before it is advanced.